From most tasks to almost none: that is how far consultations can fall when effort is lowered in a setup where a cheaper Claude executor may ask a frontier model for help. Once that happens, the pair performs worse than the executor would by itself. A wide capability gap between the two models is also required for the arrangement to pay, but it is wasted if the executor stops asking. The variable to watch in this advisor pattern is the consult rate.